# Runbook: inheriting an EFS storage setup managed by Terraform

Use this runbook when you take over an Amazon S3 bucket that serves as customer-owned storage for Enterprise Frontier Safeguards (EFS), a Claude Platform feature in beta, and the previous owner created it with Anthropic's Terraform file.

**1. Collect the complete folder.** The `.tf` file alone is not enough. It has no backend block, so Terraform's state is kept beside it. Ask for everything, including:

```text
terraform.tfstate
.terraform/
.terraform.lock.hcl
```

**2. If the state is missing, repair that first.** Without it, the next apply fails at the bucket. Either restore the state or bring the resources back with `terraform import`.

**3. Look at the IAM role names.** An earlier setup file gave roles fixed names such as `anthropic-efs-ingest`. The file that the Claude Console's **Connect storage** dialog offers now creates seven roles.

**4. Act on what you find.**

| Finding | Action |
| --- | --- |
| Fixed-name roles in a setup that passed the Console's **Test setup** check | Leave the setup and its storage destination alone. Never apply a seven-role file in this folder, because the apply deletes the fixed-name roles and cuts off Anthropic's access. |
| You're connecting a new bucket | Run only the dialog's seven-role file. |
| You're connecting a new bucket and already ran the earlier file | Read the customer-owned storage troubleshooting entry "Test setup says that Anthropic could not assume the verify role". |

**5. Read every plan.** Each apply, the first and all later ones, needs a review before you answer `yes`. On a setup's first plan, anything marked for destruction is a reason to stop.